**Q: A teammate pasted the contents of our `mcp-tunnel` Secret into a busy chat channel and deleted it a minute later. No sign anyone copied it. Can we let it go?**

**A:** No. For a Claude Enterprise MCP tunnel, a possible exposure is enough, and you don't need proof of theft. Start the compromise response, which shuts the tunnel down and replaces it, when any of these could have been exposed:

- A connect token together with a setup token
- The private key of your certificate authority (CA)
- The private key of the server certificate
- The `mcp-tunnel` Secret or the `data/` directory, either of which can hold such a key

Your case matches the last item.